To test a greeting-card designer offline, a QA engineer is building a fake server that imitates Claude's live replies. She needs to know which messages to emit, in what order and in what format.

A Claude Messages API request with `"stream": true` returns Server-Sent Events (SSE). Anthropic's example stream shows six event types in this order:

1. `message_start`
2. `content_block_start`
3. `content_block_delta`
4. `content_block_stop`
5. `message_delta`
6. `message_stop`

Each event is written as an `event: <name>` line followed by a `data:` line of JSON, and the JSON's `type` field holds the same name. Two events from the fixture look like this:

```
event: content_block_stop
data: {"type":"content_block_stop","index":0}

event: message_stop
data: {"type":"message_stop"}
```

Since the name appears in both lines, the card designer's parser can identify an event from either one.